**A checklist for designing a Claude agent**

Someone planning an agent can ask four questions. Does it run a focused set of tools in a loop? Does it collect context from its environment? Is the work valuable while mistakes stay cheap? Is its performance evaluated continuously? These questions match the four agent qualities taught in "Claude with Amazon Bedrock", a Claude Academy course that derived them from how Computer Use and Claude Code work.